Two surprises greet Felix when he tests the subagent he wrote for Claude Code. A tool he named in its `tools` field is missing, and a tool he never asked for, `SubagentHandback`, is present even after he adds it to `disallowedTools`.

Both results follow from how Claude Code resolves a subagent's tool set. The set is always limited to the tools available to subagents. A tool outside that set is never granted, even when `tools` lists it.

`SubagentHandback` is the exception in the other direction. It delivers a subagent's final report to whichever conversation receives that subagent's result, and the classifier reviews the report before delivery. It is provided only in auto mode, to most subagents other than forks, and requires Claude Code v2.1.271 or later. Under those conditions Claude Code supplies it whether Felix omits it from `tools` or lists it in `disallowedTools`.